A vineyard's cellar assistant keeps tasting notes that its agent updates between sessions. After the developer moved tool execution onto the winery's own server, a note written by one running session took a little while to appear in another.

The assistant runs on Claude Managed Agents (beta) in a self-hosted environment, and the notes live in a memory store. In cloud sessions, Anthropic mounts each store as a live FUSE filesystem. In self-hosted sessions, the SDK worker (`EnvironmentWorker`, or its `handle_item()` / `handleItem()` / `HandleItem()`) downloads a working copy and syncs it, at most once per interval (default 15 seconds). Another running session sees a change only after both have synced.

Only the Python, TypeScript and Go SDKs mount stores; the `ant` CLI worker does not. Self-hosted memory stores are unavailable on Claude Platform on AWS and Claude Models on Google Cloud (Anthropic managed).